**Example `Resource` with annotations in MCP**

A `Resource` in the Model Context Protocol (MCP) 2026-07-28 schema describes a known resource the server can read. This one represents a README file and includes an `annotations` object:

```json
{
  "uri": "file:///project/README.md",
  "name": "README.md",
  "title": "Project Documentation",
  "mimeType": "text/markdown",
  "annotations": {
    "audience": ["user"],
    "priority": 0.8,
    "lastModified": "2025-01-12T15:00:58Z"
  }
}
```

The required fields are `uri` and `name`. Within `annotations`, `audience` names the intended audience, `priority` rates importance, and `lastModified` is an ISO 8601 timestamp.